# Decision guide: the "Autocompact now defaults to 400k tokens" prompt in Claude Code

Claude Code may show a one-time prompt titled **Autocompact now defaults to 400k tokens**. It asks which of your native 1M models should use `auto`, the auto-compact window that Anthropic tunes per model, at 400K. The auto-compact window is how full the context can get before Claude Code compacts the conversation.

**Do you want every native 1M model on the tuned default?** Choose **Apply (all models)**. All of them move to `auto`, and the sizes you saved for them are lost.

**Do you want to try 400K on one model?** Choose **Apply** for the current model only. That model moves to `auto`. Each of the others keeps its saved size, or gets 1M saved if it was on `auto`.

**Do you want to hold on to your saved sizes and large windows?** Choose **Keep**. Your saved sizes stay, and models in your `/model` picker that were on `auto` get 1M saved. This choice does not reach forward: a model version released later has no saved size when you switch to it.

**Are you tempted to dismiss the prompt?** Closing it changes no setting, which means that models on `auto` compact near 400K. Dismissing is therefore not the same as choosing **Keep**.

You can change your answer later. Run `/autocompact 1M` or `/autocompact auto` for the model you're using.

If you're signed in with a claude.ai subscription, an **Apply** or **Keep** answer can carry over to your cloud sessions. When a new cloud session doesn't follow it, save or clear the auto-compact window for cloud sessions: `/autocompact` with a size saves one to your account for the current model, and `/autocompact auto` clears it, provided you run the command outside a project thread with `CLAUDE_CODE_AUTO_COMPACT_WINDOW` unset. In the terminal or VS Code, this needs v2.1.340 or later with feature-flag fetching on.